# Briefing: saved designs and Meta ads in the QuickDesign CLI

**Subject.** Two command groups in the QuickDesign CLI (`@quickdesign/cli`) deal with finished creatives: `design` manages saved designs, and `meta` deploys them to Meta and reports on performance.

**Managing designs.** The `design` commands talk directly to PostgREST, authenticated by the user's JWT, with RLS (row-level security) scoping results to that user. They require `QUICKDESIGN_SUPABASE_ANON_KEY`. There are four of them:

- `list` returns your designs, most recent first, and accepts `--limit`, `--offset`, `--category`, `--assets-only` and `--archived`.
- `get <id>` returns the full row.
- `download <id> -o <path>` saves the design's image or video to disk.
- `delete <id>` performs a soft delete by setting `isArchived = true`.

**Publishing.** The command below publishes designs as Meta ads, and those ads are created in the PAUSED state:

```text
quickdesign meta publish --account … --page … --design … [--wait]
```

A publish job can be polled with `meta publish-status <jobId>`.

**Account information.** Connected ad accounts, Facebook pages and pixels are shown by `meta accounts`, `meta pages` and `meta pixels`. Campaigns come from `meta campaigns [--account]`, ad sets from `meta adsets`, and the stored Meta account settings from `meta settings`.

**Analytics.** Performance data is available through `meta insights`, `meta report` and `meta radar`; passing `--compute` to `radar` produces fresh grades.